**The Owner's handover for a Claude Enterprise MCP tunnel**

The handover is the Owner's last step in creating an MCP tunnel in claude.ai. The Owner gives the engineer the tunnel's ID and domain, while the connect token and any setup token travel through the organization's secrets manager. For a further install of a tunnel that already exists, no new tunnel is made: the Owner opens the existing tunnel's page and creates a fresh connect token named for that install.